Every request from a wedding-speech generator started failing right after its developer typed a Claude model name from memory and tacked a plausible-looking date onto the end.

The Claude API responds with an error when a model ID is incorrect. IDs have to be copied exactly as Anthropic publishes them, never guessed or pieced together from a pattern. Where a model has an alias, the alias is the value to use; Claude Opus 4.8, for instance, is `claude-opus-4-8`.

For the latest model information, the developer can ask the Models API directly and copy the `id` it returns. In the Python SDK:

```python
for m in client.models.list():
    print(m.id, m.display_name)
```

Each line pairs the exact string for requests with the human-readable name, which makes the right one easy to spot.